An IT administrator keeps an inventory of every tool that each Claude plugin brings in, and the revenue team has asked him to add one that fills in contact details and produces files.

The plugin is FullEnrich. For enrichment, which adds work emails and phone numbers to contacts, its Claude marketplace listing names three tools, followed here by its three export tools:

```
enrich_bulk
enrich_search_contact
get_enrichment_results
export_contacts
export_companies
export_enrichment_results
```

Results can be exported as CSV or JSON. To complete his count, the administrator adds the three search tools (`search_people`, `search_companies`, `search_contact_by_email`), the three list tools (`list_industries`, `list_seniorities`, `list_functions_subfunctions`) and `get_credits`, which returns the credit balance. That brings FullEnrich to 13 tools in total.